Adding or withdrawing tools mid-conversation with `tool_addition` and `tool_removal`, or using `clear_at`, depends on the model accepting `role: "system"` messages in the middle of the history. Support is not universal across Claude models, and the Mid-conversation system messages page lists the ones that have it. A model left off that list cannot use the messages or any of the three features. Claude Sonnet 5 is an example of such a model on the Claude API.